**Designing a queue record for a paused generation job**

A job queue that parks a long Claude response and picks it up afterward needs a record with enough data to rebuild the call. That record holds the original request, every complete block received so far, and the most recent token. If a response returned a `container`, the latest container ID goes in as well. Scheduling has a deadline, since the token stops being valid after 24 hours. The value with that lifetime is the resumption token of Resumable Messages, a beta Claude API feature enabled with the `resumption-2026-10-08` header.